# Worked example: four Claude Code errors in one afternoon of plugin testing

Priya is testing a Claude Code plugin and runs into four messages. Here is how she reads each one.

**A missing program.** Claude Code displays `Command failed with ENOENT: <command>` along with `Executable not found in $PATH`. She has two options: install the program, or add its folder to `PATH`. The program is already on her machine, so she adds the folder. She then starts Claude Code again from a shell that finds the program, which the fix also requires.

**A rejected evaluation flag.** Her `claude plugin eval` run stops with `cannot be disallowed`. She had written the target last and abbreviated a tool name. She corrects both, using the built-in tool's exact name and moving the target in front of the flag:

```
claude plugin eval <target> --disallow-tools <exact-built-in-tool-name>
```

**A command that has to be typed in person.** Later, with Remote Control in use, she sees `/subtask only runs when you type it yourself in this session`. This is one of the limitations of Remote Control. She types `/subtask` in the terminal, and the Claude mobile app would have been the other valid place to type it. A message containing `didn’t start. To run it, type it yourself` has the same remedy.

**An output style that depends on a settings file.** In another session, she gets `Output styles are saved to local settings (.claude/settings.local.json), which this session doesn't load`. The text tells her two things: Claude Code keeps output styles in `.claude/settings.local.json`, and this particular session doesn't load that file.